**Q: I wrote "never touch production" in our Claude Tag channel instructions. That blocks it completely, right?**

No, a sentence in the instructions does not enforce anything on its own. Channel instructions, the rules a person writes for a channel, are guidance that Claude Tag follows closely. Claude reads them in every new thread, and they outrank its memory notes, but they are not a hard lock. A line such as "Investigation is read-only; never touch production." is reasonable to include, because it tells Claude how to behave in that channel. For anything that must never happen, though, rely on a setting or an access control rather than on the wording of the instructions.